The "Doer-Verifier" agent harness is an arrangement in which one AI agent is given the job of doing a task and another agent is given the job of checking the first agent's work. Anthropic describes it in the article "Building effective human-agent teams" (June 24, 2026), under the lesson on building trust over time, and says that, as with humans, dividing the work this way often helps.